**Our billing person wants to tweak a Managed Agents environment through Terraform with her own login. Will the apply go through?**

With only the billing role, no. A login used with the Anthropic Terraform provider acts with its owner's role. Creating, changing or destroying agents, deployments, vaults, vault credentials or environments for Claude Managed Agents (all `beta_` types that call beta APIs) takes at least a developer role. Someone with a lower role, such as user or billing, can read those resources, but the API refuses those changes.

The developer role can be held in the organization or in the workspace that the login acts in. In that workspace, Workspace Limited Developer counts too. The login also needs the default scopes, which `--scope org:admin` replaces.